**`display_name` and `SKILL.md` `name` changes on `anthropic_skill`**

`display_name` on an `anthropic_skill` resource and the `name` in the skill's `SKILL.md` are not edited in place by the Anthropic Terraform provider. Changing either one replaces the skill, and the replacement deletes all of its versions. Turn off deletion protection before you make the change. The `deletion_protection` argument defaults to `true`, and while it is on, a plan that would replace the resource fails.